On a Mac, Claude operating the computer can look at an app installed from an artifact, yet typing and clicking inside that app are beyond it. Some artifacts never become apps in the first place: live artifacts from Claude Cowork, legacy artifacts, and template-based ones like Sheets, Slides, and Docs. Both restrictions are among the launch limitations of Install as app, the beta feature in Claude Desktop.